**An office machine with no public address**

A dental lab wants an agent to rename and sort scan files on a workstation in its back room. That machine has no public hostname, and the contractor setting it up was about to rig a tunnel so that Anthropic could reach it.

The tunnel is unnecessary. Claude Managed Agents (beta, on the Claude API and Claude Platform on AWS) offers an always-on pattern for self-hosted workers. The worker is a long-running process that keeps polling the work queue. All of its requests are outbound HTTPS, which means no endpoint is exposed to Anthropic.

The contractor can start either the `ant` CLI worker or an SDK worker in Python, TypeScript or Go, since all of them support always-on polling. The cost of this pattern is a process that stays up and polls even when no sessions are waiting.